A product counsel at a furniture retailer learns that the merchandising team wants AI to write product descriptions. She needs to know whether the company's AI policy already allows it.

The policy-monitor skill in the AI Governance plugin (`ai-governance-legal`, in the anthropics/claude-for-legal GitHub repository) answers this in direct query mode, where the user describes a proposed AI practice as the argument to `/ai-governance-legal:policy-monitor`. The skill tells Claude to check the practice against the current AI policy and the use case registry on six points: use case category, scope of AI use, automated decisions, disclosure to affected parties, vendor data use, and human oversight. The results go into a diff table that sets the current policy or registry position beside the proposed practice. Its verdict column takes one of three values: 🟢 Covered, 🟡 Gap or 🔴 Conflict. The result is a draft for attorney review.